**Roster: the proteins in the Binder Gauntlet PD-L1 back-test, by role**

Anthropic's Binder Gauntlet skill, in the anthropics/life-sciences repository, tested its scoring screen on public sequences that each had an assigned role. Scores are ipSAE interface confidence, and "all three" averages fast ESMFold2, full ESMFold2 and Protenix.

**Anchors** tie the batch to the rubric's Part 3 table, measured a day earlier and reproduced to within 0.02 in every entry. On "all three", engineered high-affinity PD-1 (PDB 5IUS, chain A) scored 0.84, natural PD-1 ectodomain (PDB 4ZQK, chain B) 0.83, barstar against PD-L1 (PDB 1BRS, chain D) 0.03 and shuffled natural PD-1 0.00.

**The scale control** put barstar on a different target, its own partner barnase. Both ESMFold2 configurations gave 0.89. Barnase has no alignment, so full ESMFold2 ran in single-sequence mode and Protenix was left out.

**Known PD-L1 binders** came in three formats:
- the single-domain antibody KN035 (PDB 5JDS), which is envafolimab's PD-L1-binding domain;
- the variable regions (Fv) of atezolizumab (5X8L), durvalumab (5X8M), avelumab (5GRJ) and BMS-936559 (5GGT), from their PD-L1 co-crystal entries;
- the de novo binders DBL1_03 (7XYQ) and DBL2_02 (7XAD) of Gainza et al., *Nature* 2023.

**Presumed non-binders**, eleven in all, were matched to those formats. Binders of unrelated targets were one single domain of caplacizumab, the single-chain Fv brolucizumab, an anti-EGFR adnectin, the anti-HER2 DARPin H10-2-G, the anti-HER2 affibody ZHER2:342, an anti-CTLA-4 anticalin and Neoleukin-2/15, a de novo interleukin-2 mimetic. Top7, α3D, the protein G B1 domain and ubiquitin represented folded proteins with no binding role. The label is a presumption: the authors know of no assay of any of them against PD-L1.